Every page in Hana's design-system docs looks different because each engineer organizes it their own way. As the team's technical writer, she wants write-ups produced in Claude Code to share one layout.

Template-based generation is the Claude Code plugin command pattern for this; the command-development reference in Anthropic's plugin-dev plugin recommends it for standardized output generation. The command loads a template bundled in the plugin and asks for output about `$1`, the first argument, that follows the template's structure. `${CLAUDE_PLUGIN_ROOT}` resolves to the plugin directory, and `argument-hint` names the expected argument:

```markdown
---
description: Generate documentation from template
argument-hint: [component-name]
---

Template: @${CLAUDE_PLUGIN_ROOT}/templates/component-docs.md

Generate documentation for $1 component following the template structure.
Include:
- Component purpose and usage
- API reference
- Examples
- Testing guidelines
```

Hana keeps her layout in `templates/component-docs.md` inside the plugin.